**Q: My habit is to ask Claude for a full draft and then tidy it up. Is that how the writing lesson in AI Fluency for Scientists does it?**

It takes a different route. The key takeaway of the writing lesson in Claude Academy's AI Fluency for Scientists (beta) is to stay involved at every stage: first the structure, then each piece, then the whole thing. In the exercise, you choose a reader and start a one-page memo about what will look most different about your work a year from now, and how you will experiment your way there. You build it with Claude in stages, settling the structure, then the thesis, then one paragraph at a time, with your feedback at each stage.